A tech lead keeps special conventions for the payments folder in a `CLAUDE.md` file inside that subdirectory. She worries that when Claude peeks at a file there through the shell instead of the Read tool, it will miss those conventions, so she pastes them into every prompt.

She can stop pasting. When Claude views a file with a single-file Bash viewing command, Claude Code also loads any subdirectory `CLAUDE.md` and any path-scoped rules that apply to that file. Path-scoped rules are instructions tied to particular file paths.

The qualifying commands are `cat`, `nl`, `bat`, `batcat`, `head`, `tail`, `sed -n 'X,Yp'`, `grep`, `egrep`, `fgrep`, and `rg`, each run on one file without pipes or redirects. For example, `cat payments/refund.py` brings in the payments folder's `CLAUDE.md`.